Product, Process, and Performance are the three layers of a creative practice in the Claude Academy course "AI Fluency for Creative Work". Each layer runs its own Description and Discernment loop, in which you articulate that part of your practice and create explicit standards from what you articulated. Process standards sit at the level of individual steps, and Performance refers to your behavior as a working creator.